**"Provide clear feedback to users" in Claude moderation deployments**

"Provide clear feedback to users" is a best practice that Anthropic lists for running Claude-based content moderation in production. It applies whenever user input is blocked or a response is flagged. The feedback should be informative and constructive, so that people understand why their message was flagged and how to rephrase it appropriately. In Anthropic's Python examples for the Claude API, the text comes from the `explanation` field of the JSON that Claude returns, where `assessment` is the parsed reply:

```python
explanation = assessment.get("explanation") if contains_violation else None
```